**We never set an egress mode in our sandbox charts on self-hosted Claude Managed Agents 0.14.0 and things worked. Can we keep leaving it out?**

No. When you upgrade a Kubernetes deployment from 0.14.0 or earlier, `helm upgrade` requires `egress.mode`, and it has to appear in every sandbox values file, so a deployment with three such files sets it three times.

If you want the old default that you've been running on, use these settings together:

- `egress.mode` set to `publicInternet`
- `egress.clusterCIDRs`
- `egress.cmaServer`

Add them to the copies of your sandbox values files (such as `cma-values.yaml`) that you place in the new release's top directory.